A nonconformance report (NCR), as defined by the `ncr-writeup` skill in Anthropic's Claude for Manufacturing plugin, is "the formal record that something did not meet its requirement." The skill says it is written by whoever found the problem. That person may be an inspector or an operator, or someone who had a customer complaint land in their inbox.